**Q: Getting a 400 with `organization_type_not_supported` when I list roles. Bad parameter?**

The cause is your organization's type, not a query parameter. The Claude API's List RBAC Roles endpoint, `GET /v1/organizations/rbac_roles`, can return HTTP status 400 with the error code `organization_type_not_supported` when the endpoint does not support the organization's type. You'll find that code in `error.details.error_code` in the response body.

The RBAC Roles API supports Claude Enterprise organizations only, so this error means the request was made for an organization of some other type. Changing `limit` or `page` won't resolve it. Confirm that the organization you're calling for is a Claude Enterprise one.